Nothing stuck. An administrator for a museum audio-guide chatbot chose the team's S3 bucket for two storage settings, clicked save, got a refusal, and found that neither choice had been applied.

This is how the Data retention page behaves for a Claude Platform workspace using Enterprise Frontier Safeguards (EFS, in beta) with customer-owned storage. At save time, Anthropic checks whether the bucket selected under **Safety Case and Transcript storage** is set up for Transcripts and Safety Cases. A refusal stops the entire save, not only that one setting.

The administrator should look at the bucket's role names first. Fixed names such as `anthropic-efs-ingest` mean the bucket can't receive these files, and a new bucket is needed. With a suitable bucket, she selects it under both **Safety Case and Transcript storage** and **Sealed Safety Data storage** and saves again.